Letting a lawyer act in one pass is the declared aim of IP clause review in the anthropics/claude-for-legal repository. To meet it, the memo explains each IP clause's effect, its departure from market or the team's standard position, its risk, and a specific redline when one is appropriate. The layout has seven parts in sequence: work-product header, bottom line, assignment gap check, clauses by severity, consistency flags, jurisdiction note, approval routing. This template belongs to the ip-legal plugin's ip-clause-review skill.